Wonder is a design plugin in the Claude marketplace whose tool list includes a group for images and a group for actions. Claude uses the plugin to create and edit designs on a canvas built on real HTML and CSS. The image group has three tools and the action group has two.

Images:

```
fetch_image_content
fetch_image_description
prepare_image_upload
```

Actions:

```
list_actions
execute_action
```